**Getting effective spend limits as `SpendSummary` items**

An organization's effective spend limits are listed with a `GET` request to `/v1/organizations/spend_limits/effective`, and the awaited result in the Anthropic Rust SDK is typed `Page<SpendSummary>`. To make that request from Rust, build an `EffectiveListParams` value, start at `client.organization()`, chain `spend_limits()` and then `effective()`, and pass the value to `list`.

```rust
// effective_params: EffectiveListParams -> Page<SpendSummary>
client
    .organization()
    .spend_limits()
    .effective()
    .list(effective_params)
    .await;
```